A tech lead at a mapping company has finished writing translation instructions for a port and worries that one bad instruction will be copied into every file.

Step 2 of Anthropic's code migration process, published July 16, 2026 for Claude Code, stress-tests the rules with a mini-migration that serves as a "shakedown cruise" for the larger job. For Bun's move from Zig to Rust, Jarred Sumner used three agents. One translated three files using the rulebook, the document of translation rules. Another translated three files "like a senior Rust engineer." A third used the diff between the results to create new translation rules. At this stage Sumner caught two critical issues that would have created numerous problems if the work had fanned out across all 1,448 files.